The `build-agent` skill in Anthropic's Small Business plugin tells Claude to say plainly when a task shouldn't become a new skill. It names two cases: a shipped skill such as `invoice-chase` may already cover the task, or the task varies too much to automate and a checklist may serve better. The stated reasoning is that an unnecessary skill costs the owner trust when it fails and clutters the router, the part of the plugin that picks a skill from a plain-English request, for every future request.